To begin pulling token usage and USD cost for a Claude Enterprise organization, a key with the `read:analytics` scope has to be created and access has to be turned on at claude.ai/admin-settings/api-access. The person who does both is the organization's Primary Owner. These steps open the usage and cost endpoints, announced in beta on May 7, 2026, of the Claude Enterprise Analytics API.